When a veterinary clinic signs up for an appointment-notes assistant, the vendor wants Anthropic to know that clinic as a distinct customer. Signups arrive through a TypeScript web app, while bulk imports run in Python, so the developer needs the right call in both languages.

Claude API user profiles register end customers so that their requests can be attributed to them. The method is `client.userProfiles.create` in the TypeScript SDK and `client.user_profiles.create` in the Python SDK. It returns a profile object, and its `id` (a `uprof_` value) is what gets attached to that clinic's requests.

```python
profile = client.user_profiles.create(name="Oakfield Animal Clinic")
clinic_profile_id = profile.id
```

Whichever path registers the clinic should save the ID, since the call isn't idempotent. A clinic gets one profile, not one per vet. Omitting `access_type` gives the default, `application`, which suits a customer that uses the vendor's product.